**What key authorizes booking a callback in Zoom Contact Center?**

Use `ZCC_SCHEDULED_CALLBACK_API_KEY`. The Zoom plugin in Anthropic's knowledge-work-plugins repository has a Contact Center reference that lists this `.env` key as the authorization for callback scheduling, and it applies to scheduled callback flows. The value is found in the Contact Center campaign/flow callback configuration. That location differs from the Embed Web Tag page that supplies `ZCC_CAMPAIGN_API_KEY` and `ZCC_WEB_API_KEY`. It is also distinct from `ZOOM_REDIRECT_URI`, which holds the OAuth callback URL for the user OAuth flow.